**Q: I've run plenty of migrations and I'm wary of tools that rewrite code unattended. What does the AWS Transform plugin talk to, and does a person get a say along the way?**

The AWS Transform plugin for Claude connects to the AWS Transform MCP server (MCP stands for Model Context Protocol). Through that connection it does three things: it runs assessments, generates migration plans, and executes transformations. A person does get a say. The plugin's listing states that all of this happens "with human-in-the-loop checkpoints at every stage", meaning points where a human is involved in the process. Those checkpoints apply across assessment, planning, and execution rather than only at the end.